A one-sentence batching nudge is the fix when Claude Fable 5.1 sends independent tool calls one turn at a time in a coding or computer-use loop on the Claude API. It belongs at the end of the current request and reads:

```text
First privately list what you need next; then request every item that doesn't depend on another's result in this one response.
```

The wording asks the model to work out its upcoming needs first, and then to put every call that is independent of the others into the same response.